**True or false: four claims about rejoining a Managed Agents session from Go**

Each statement concerns a Go SDK client (beta API under `client.Beta.Sessions.Events`) that reconnects to a Claude Managed Agents session already in progress.

**"Fetch the history, then open the stream."** False. The order runs the other way. `StreamEvents` comes first so that the stream is open and buffering, `ListAutoPaging` lists past events second, and `stream.Next()` is called only after the history has been read.

**"Duplicates are detected by comparing message text."** False. The key is the event's `ID`. A `map[string]struct{}` holds the IDs from the history, and a live event whose ID is already there is skipped.

**"The set of seen IDs keeps growing during the tail."** True. Every new live event's ID goes into the map before the event is handled.

**"Any idle event means the loop can exit."** False. A `BetaManagedAgentsSessionStatusIdleEvent` whose `StopReason.Type` is `"requires_action"` means the session is waiting on your program. The loop keeps streaming, and each paused call gets its answer at its own event. Other stop reasons end the loop.

The live part of the loop shows the last three answers together:

```go
tail:
for stream.Next() {
    event := stream.Current()
    if _, seen := seenEventIDs[event.ID]; seen {
        continue
    }
    seenEventIDs[event.ID] = struct{}{}
    switch event := event.AsAny().(type) {
    case anthropic.BetaManagedAgentsAgentMessageEvent:
        for _, block := range event.Content {
            fmt.Print(block.Text)
        }
    case anthropic.BetaManagedAgentsSessionStatusIdleEvent:
        if event.StopReason.Type != "requires_action" {
            break tail
        }
    }
}
```

The label on `break tail` makes the statement leave the `for` loop from inside the `event.AsAny()` type switch.